**Minimum JSON for the local Microsoft 365 connector in Claude Desktop on 3P?**

Add an entry to `managedMcpServers` with four required fields:

```json
{
  "name": "Microsoft 365",
  "server": "microsoft365",
  "tenantId": "DIRECTORY_TENANT_ID",
  "clientId": "APPLICATION_CLIENT_ID"
}
```

The `name` is a unique display name that users see in connector settings. The `server` field must be `microsoft365`. For `clientId`, use the Application (client) ID of the Microsoft Entra app that you registered specifically for local mode, not the app used for the remote connector. For `tenantId`, use your Directory (tenant) ID.

Leave `url`, `transport`, and `command` out of this entry. Claude Desktop rejects an entry that mixes `server` with any of those three fields.